**Q: Can I feed three memory stores into one dream and have it merge them?**

No. In the Claude API's beta Create a Dream endpoint (`POST /v1/dreams`, header `anthropic-beta: dreaming-2026-04-21`), a dream is a job that reorganizes one memory store using past sessions, and its `inputs` array holds exactly two entries. One has `type: "memory_store"` and a `memory_store_id`. The other has `type: "sessions"` and a `session_ids` array. Neither can be repeated or left out. Multiple sessions go inside the single `sessions` entry, as in this example with placeholder IDs:

```json
"inputs": [
  {"type": "memory_store", "memory_store_id": "memstore_..."},
  {"type": "sessions", "session_ids": ["sesn_...A", "sesn_...B"]}
]
```